Remote sessions, attachments and Claude's memory for the project are removed as a group when a Claude Enterprise organization deletes a project in claude.ai's new projects experience, where Claude coordinates related work in one ongoing conversation. Work in progress is interrupted, since any running session stops. On success the Compliance API no longer returns those items, and erasure of the stored content follows, although certain content, including some remote sessions, can be left behind. The endpoint is Delete project, and its effect is permanent.